Claude Artifacts invites, before December 10, 2026, could be accepted only by someone with a Claude account under the exact email address that had been invited. An existing account under a different address was not enough. The Claude changelog entry of that date lifted this requirement for invites to artifacts whose owner is on a Pro, Max, or Ultra plan, though company domain restrictions still apply.